Anthropic's "Optimizing for cost and intelligence" page for Claude Platform attaches a warning to its own comparisons. Many of the benchmarks it cites are public, which means their tasks might have appeared in a model's training. Where that happened, scores can rise and costs can move, and the size of the effect can differ from one model or setting to the next. Developers should read the comparisons as a guide and verify them against their own tasks.